**SILENCE markers in Translation A**

SILENCE markers flag questions that the migration's rulebook and inventory left unanswered. In run1-toml, the first dogfood run of Anthropic's code-migration-kit-with-claude-code, the difference report confirmed 9 of them in Translation A, the rulebook-guided TypeScript port of toml 0.10.2's encoder. They sit at lines 49, 59, 73, 82, 95, 182, 355, 472 and 505; grep hits at 218 and 293 are cross-references. Because the ValueError question appears twice, the 9 markers encode 8 distinct questions. The report verified all 8 as genuine silences.